`--kill-session-after-min <n>` limits each session on a Claude Code self-hosted runner to N minutes of wall-clock time, as a safety limit for stuck sessions. Its default, `0`, disables the limit. On v2.1.260 or later, reaching the limit releases the session first rather than terminating it at once. The environment variable `SELF_HOSTED_RUNNER_MAX_LIFETIME_MS` expresses the value in milliseconds. The runner executes Claude Code cloud sessions on your hosts; self-hosted environments are in public beta on Team and Enterprise plans.

```bash
claude self-hosted-runner --environment-secret-file /etc/runner/secret \
  --kill-session-after-min 480
```